**When the retry mention doesn't work the first time**

Suppose you mention `@Claude` in a Slack thread to restart work after the session's machine stopped, and Claude again reports that it lost its connection. The underlying problem is still present. The fix is a pause of a few minutes followed by another mention in the thread. That is the handling for a Claude Tag disconnect message that returns after a mention.